**The manga translation bottleneck and Orange's response**

Manga reaches readers outside Japan mainly through translation, and very little of it is translated. Anthropic's customer case study of the manga startup Orange puts the share of Japanese manga that receives an official translation at only 2%. It describes this as a massive bottleneck, because demand keeps growing along with the rising popularity of anime. The work is slow for reasons built into the medium: manga combines cultural context, visuals, text and specialized expressions, which makes translation both challenging and time-consuming.

Orange is a small company in the entertainment industry, based in the Asia Pacific region. It uses Claude, through the Claude Platform, to deliver English-translated digital manga to a global audience. Complex translation tasks are automated, while the natural dialogue and character voices that make manga distinctive are preserved.

Rei Kuroda, VP of Studio Localization/Head of International Business at Orange, tied the company's goal to both readers and creators: "By developing a more efficient translation process, we aim to deliver all manga to everyone, creating a world where all can enjoy manga and ensuring creators receive proper returns for their work."

One measure of progress is delivery capacity, counted in books per month. According to the case study, Orange raised this figure from 5 to 50 with Claude, a 10x improvement.

The company's stated ambitions were wider than manga. At the time of the case study, Orange aimed to use AI to break down language barriers in entertainment, and it planned to extend its use of Claude to anime and other forms of entertainment.